**Q: What can I actually configure for web search on a Bedrock agent in Anthropic's Terraform provider?**

The `anthropic_beta_bedrock_agent` resource, which defines a Managed Agents agent on Amazon Bedrock, configures web search in the `tools.agent_toolset_20260401.configs.web_search` block. That block takes five attributes, and all of them are optional:

- `allowed_domains` limits results to the listed domains and their subdomains.
- `blocked_domains` excludes the listed domains and their subdomains.
- `enabled` sets whether the tool is available to Claude.
- `permission_policy` controls whether calls are auto-approved or require confirmation.
- `user_location` gives an approximate location for localizing results.

The two domain lists cannot be combined in the same block. The provider is in public beta, so breaking changes may require updates to your configuration.